The conversation breakpoint for Claude API prompt caching belongs on the last content block of the turn that was appended most recently:

```json
// Last content block of the last user turn
messages[-1].content[-1].cache_control = {"type": "ephemeral"}
```

Here `messages[-1]` is the newest turn and `content[-1]` is its final block. With the marker in that position, the following request reuses the entire prior conversation as a cached prefix, provided that nothing earlier in the prompt has changed.